The `read` role is the IAM role that Anthropic uses to read and list `slab/`, `media/` and `slab-manifest/` in your Amazon S3 bucket under Enterprise Frontier Safeguards (beta) customer-owned storage. Its only permission on the bucket's KMS key is `kms:Decrypt`. Its counterpart, `ingest`, writes your Sealed Safety Data under `slab/` and `media/` and holds two key permissions, `kms:GenerateDataKey` and `kms:Decrypt`.